**I've added the Denodo MCP Connector to Claude Desktop. It talks to Virtual DataPort on its own, right? Nothing else to run?**

No, something else does have to be running. The Denodo MCP Connector connects Claude Desktop to a running Denodo MCP Server, and that server is a requirement of the extension. The server must be v9, build 20260317 or later, and it must be both running and accessible. If your Denodo MCP Server is an earlier build than 20260317, is stopped, or cannot be reached, it does not meet the connector's stated requirement. Check the server's version and build number before trying to query your Denodo Virtual DataPort database through Claude Desktop.